The `sub` claim, which identifies a user in the ID token from signing in with Claude (beta), does not change when that user is unlinked. Unlinking ends the sign-in connection, the lasting link between the app and the user's Claude account, but it doesn't block the user, who can sign in again. An app that wants to stop further sign-ins by that user has to block the `sub` itself.